**Q: A teammate says the sample code reviewer in plugin-dev's agent template checks a project's own CLAUDE.md standards, not only generic ones. True? How is its prompt laid out?**

Your teammate is correct. The system prompt of `code-quality-reviewer`, the sample agent in the plugin-dev plugin's AI-Assisted Agent Generation Template for Claude Code, tells the agent to analyze four areas:

- Code quality (duplication, complexity, clarity)
- Security (OWASP top 10, input validation)
- Best practices (error handling, logging, testing)
- Project-specific standards (from CLAUDE.md)

That list appears under "Review Process". The prompt as a whole starts with a role statement, "You are an expert code quality reviewer specializing in identifying issues in software implementations.", followed by "When to invoke", "Your Core Responsibilities", "Review Process" and "Output Format".